A technical writer has inherited a messy documentation folder. One flowchart exists only as Mermaid text, another as an SVG image file, and a third has yet to be built from a specification. He would like all three to end up as diagrams in the same tool.

The Lucid connector for Claude, listed in the Claude marketplace, includes tools that build diagrams from other inputs. Their names state the starting material:

- `lucid_create_diagram_from_mermaid` starts from Mermaid
- `lucid_convert_svg_to_diagram` starts from an SVG
- `lucid_create_diagram_from_specification` starts from a specification

These sit within an integration whose stated purpose is having Claude generate foundational Lucidchart diagrams directly from a conversation. Two of the three tools use "create" in their names, while the SVG tool uses "convert," a detail worth noting when he looks for it in the connector's tool list.